To speak with Claude about a coding session from your phone, open a cloud session in Claude Mobile and tap the sound wave symbol, which is the voice mode icon; an app update is the fix when it doesn't appear. Tapping the X hangs up. At claude.ai/code or in Claude Desktop, the controls are labeled: "Talk to Claude" in the session's prompt box begins the conversation and "End call" finishes it. These steps start and stop a voice call in Claude Code, which is in beta for Pro, Max, Ultra and Team plans.